# The Standards Beneath MCP Authorization

Authorization in the Model Context Protocol (MCP) lets only permitted users reach a server's sensitive resources and operations. It is optional, and its OAuth flow applies to HTTP-based transports. Servers that use the stdio transport should retrieve credentials from the environment instead.

MCP authorization, as documented for the 2026-07-28 protocol version, builds on eight existing specifications: OAuth 2.1, RFC 9728, RFC 8414, OpenID Connect Discovery 1.0, RFC 8707, RFC 9207, the OAuth Client ID Metadata Document, and RFC 6750.

The core authorization framework is OAuth 2.1, an IETF draft identified as `draft-ietf-oauth-v2-1-13`. MCP authorization works with any authorization or identity system that meets its requirements. Three parties take part. The MCP server is an OAuth resource server, which validates access tokens and doesn't issue them. The MCP client is an OAuth client acting on behalf of a user. The authorization server authenticates the user and issues the tokens, either as a separate service or hosted together with the MCP server.

The remaining specifications each cover a narrower subject. RFC 9728 is the specification for Protected Resource Metadata (PRM). After a request without a token receives a `401` with a `WWW-Authenticate` header, the client fetches the PRM document from the MCP server and reads `authorization_servers` and `scopes_supported` from it.

Bearer Token Usage is the subject of RFC 6750. Once the client holds an access token for the MCP server, it sends the token with its MCP request, in a header of the form `Authorization: Bearer <token>`.